Signups on a language-learning app fell sharply one afternoon, and the release manager suspects something that shipped that day. She would like @Claude in Slack to see what went out without her listing every merge.

The `claude-tag-oncall` plugin from `anthropics/claude-tag-plugins` covers this when a code host, GitHub or GitLab, is connected. A workspace admin adds it as an agent connector, a connection under Claude's own identity. Connecting it unlocks three things. Claude can see recent merges and deploys, which answer "what changed just before onset", the point when the problem started. It can link a fix to the actual change. And it can open a draft PR when the fix is code.

With that in place, she can ask in the incident channel, "@Claude why are signups down over the last 2 days?"